**`workflowSizeGuideline` values in Claude Code**

`workflowSizeGuideline` is a string setting in Claude Code that sets how many agents Claude aims for in the dynamic workflows it writes. It accepts four values:

- `"small"`: fewer than 5 agents
- `"medium"`: fewer than 10 agents
- `"large"`: fewer than 50 agents
- `"unrestricted"`: no guideline, so Claude sizes the workflow to the task

Claude Code passes the value to Claude as advice. It is not an enforced cap on the agent count.

```json
{
  "workflowSizeGuideline": "large"
}
```